**Questions and answers: the `frontend-design` plugin**

*Who maintains the Frontend Design plugin, and where is it?*
Anthropic does. The plugin is found in the `/plugins` folder of the `claude-plugins-official` repository on GitHub. That folder holds internal plugins that Anthropic develops and maintains. The repository has a separate folder, `/external_plugins`, for third-party plugins added before submissions moved to claude.ai/directory/manage and for Anthropic's channel plugins.

*What problem is it meant to address?*
Its README presents it as a way to avoid generic AI aesthetics. The stated output is frontend interfaces that are both distinctive and production-grade.

*What does Claude do when it receives a frontend request with this plugin?*
The README names two actions. Claude settles on a clear aesthetic direction, and it implements production code, paying what the README calls "meticulous attention to detail."

*Where is there more detail on writing prompts for frontend design?*
The README's "Learn More" heading points to the Frontend Aesthetics Cookbook, which it recommends for detailed guidance on prompting for high-quality frontend design.

*Is that cookbook stored with the plugin?*
No. It is the notebook `coding/prompting_for_frontend_aesthetics.ipynb`, and it belongs to the anthropics/claude-cookbooks GitHub repository rather than to `claude-plugins-official`.